An agency employee who hopes to use their Claude for Government access in a Claude mobile app won't be able to, since the mobile apps don't offer Claude for Government. The way in is whichever Claude apps the agency has chosen to provide to its members, such as Claude Desktop. Which apps a member can use depends on the agency, so the set is whatever that agency makes available.